**Adding connectors to an app review that's already open**

You published your Sign in with Claude (beta) OAuth app without including connectors, and Anthropic's review of it is under way. Joining connectors to that review may still be possible. Switch to your default workspace in the Claude Console, open the app's **Settings** tab, and look under **Connectors**, where **Submit for review** might be offered.